Suppose a company reaches Claude through Claude Platform on AWS and wants each agent session to run in an isolated Linux container in the cloud. That capability exists there in beta. It also exists in beta on the Claude API and on Claude Models on Google Cloud (Anthropic managed), which makes three platforms in total. The capability is called cloud sandboxes, and it belongs to Claude Managed Agents.